**I proved my tool is wired up. Why track calls every round?**

*Before starting my eval loop I ran a probe showing that my Claude agent can call its tool. Isn't the score enough from here on?*

No, because the two checks answer different questions. Your pre-loop wiring probe shows that the mechanism can work. It doesn't show that the mechanism fired in a particular round. During hill-climbing, track a leading indicator of engagement as its own column, separate from the score: how often the agent called the tool, wrote to memory or produced the artifact. With both columns you can ask "did the mechanism engage?" and "did it help?" independently for every round.